To close the help menu in Claude Code, press Escape. If you would like another keystroke to close it, run `/keybindings` to open your configuration file and add a binding for the state in which the help menu is on screen. Claude Code names that keybinding context `Help`, and the action that Escape triggers there by default is `help:dismiss`.